Raising effort on a Claude model does not guarantee a better eval score. One measured model family did better at medium than at high, and another measured case had a knee in its scores that a test of just the lowest and highest settings would have missed. Both findings describe the effort curve, the relationship between effort and score, which is specific to each Claude model family and can be non-monotonic.